A platform engineer at an insurance firm, Tomasz, pointed his organization's Claude Code traffic at Amazon Bedrock through a custom address. A developer says that everything works, but Tomasz can't tell whether her session uses the company's setup or credentials and settings she had configured herself.

His setup lives on the **Connection** page of the Enterprise Admin Console, which sets the provider that Claude Code uses for developers who sign in to the organization. To confirm it, the developer starts `claude` and runs `/status`. When the organization uses a cloud provider, the **API provider** row names that provider and ends with `(chosen by your organization)`. Because Tomasz also set a base URL, he checks the **Bedrock base URL** row, which should show the company's address. With another cloud provider, the matching base URL row for that provider shows the address instead.